Pointing an existing Terraform-managed memory at a different memory store is not an in-place edit with the Anthropic provider. The resource is destroyed and re-created when the store changes. The argument behind this behavior is `memory_store_id` on `anthropic_beta_memory`, which holds the `memstore_...` ID of the store where the memory, a text document at a path, is created.